Anthropic's `k12-lesson-plan-creation` skill lists among its non-negotiables for grades 9–12 science that "mathematical models are explanatory, not decorative." In the skill's view, an equation or graph that a student cannot connect to a physical mechanism counts as calculation and not as modeling. Students must therefore explain two things about any mathematical model they use: what each variable represents, and why the relationship takes the form it does.